The reader of a quarterly earnings update is assumed to have seen the initiation report already. Such an update shows key metrics only, in one to three summary tables, and contains no complete balance sheet, cash flow statement or P&L. This limit on tables is one of the critical requirements set by earnings-analysis, a skill that Anthropic publishes in its GitHub repository anthropics/financial-services.